`ANTHROPIC_API_KEY` is the environment variable for supplying a Claude API key. An environment variable is where the key belongs, because writing the key directly into code is a common mistake that can leak it and lead to 401 errors (`authentication_error`). A 401 is not retryable. Set the variable outside the program:

```bash
export ANTHROPIC_API_KEY="your-api-key"
```